**I write a lot of Markdown, so I was going to convert the odd `{/* */}` comments in the MCP charter template into HTML comments and rewrap the long ones. Any problem with that?**

Both edits cause trouble. Charters for Model Context Protocol (MCP) working groups and interest groups are MDX files, and HTML comments break the MDX build. Rewrapping is also unsafe, because `npm run format` corrupts a `{/* */}` comment that spans more than one line.

You have two safe choices for the guidance comments that come with `.github/CHARTER_TEMPLATE.mdx`. One is to delete them from your charter file. The other is to leave them exactly as written. Your edits belong in the placeholders, which you replace with the group's own details.